"Show me every claude.ai chat updated since June 1, 2025," says the ticket on a sysadmin's desk at an energy utility. She wants a shell command to test before writing the scheduled job.

The utility is a Claude Enterprise organization, so the Compliance API's List chats endpoint is available. With a Compliance Access Key holding `read:compliance_user_data`, the request is:

```bash
curl -G "https://api.anthropic.com/v1/compliance/apps/chats" \
  -H "x-api-key: $ANTHROPIC_COMPLIANCE_ACCESS_KEY" \
  -H "anthropic-version: 2026-10-21" \
  --data-urlencode "order_by=updated_at" \
  --data-urlencode "updated_at.gte=2025-06-01T00:00:00Z" \
  --data-urlencode "limit=100"
```

`updated_at.gte` sets the earliest update time to include. `order_by=updated_at` must accompany it, because time bounds have to match the sort key. `limit=100` sets the page size. Since `user_ids[]` is absent, the query spans the organization. The response holds chat metadata only, and `has_more` shows whether another page follows.